Wen operates a gateway whose load balancer bounces every `http` request over to `https`. Opening `/v1/models` in a browser shows the full model list, yet developers whose `ANTHROPIC_BASE_URL` uses the `http` address see none of those models in Claude Code's `/model` picker, and no error appears.

The bounce is the problem. Gateway model discovery, which `CLAUDE_CODE_ENABLE_GATEWAY_MODEL_DISCOVERY=1` enables for Anthropic Messages gateways, has Claude Code request `/v1/models` at startup with the developer's credential attached. Claude Code counts any redirect on that request as a failure, so that the credential can't leak to the redirect's target. An upgrade from `http` to `https` gets no exception, and the failure is silent.

Wen has to make `/v1/models` answer directly at the base URL configured in `ANTHROPIC_BASE_URL`, with no redirect in between.